Claude Cowork, which runs in the Claude desktop app, takes its working material from the user in three ways: files dropped in, a folder on the computer that Claude is pointed at, or a connected app the user relies on often, such as Slack, Gmail, Notion or a CRM. With that material in place, the user describes the deliverable wanted at the end and adds any necessary context. Austin Lau of Anthropic gave these as two early steps in his June 2026 guide.